**How a skill edit reaches the next analyst session**

Once a participant publishes a new version of the edgartools skill in Act 4 of Anthropic's research-desk workshop (in the cwc-workshops GitHub repository, built on Claude Managed Agents), the change arrives automatically in the next analyst session that starts. A skill is a versioned set of instructions that agents load on demand, and this pickup happens because of the way the workshop's agents point to it. Their reference to the skill is set to `version: "latest"`.